**The parts of Agent Battle and where they live**

Agent Battle is a 45-minute hands-on workshop on Claude Managed Agents, kept in the `agent-battle/` directory of Anthropic's `anthropics/cwc-workshops` GitHub repository. Each participant configures an agent, and Anthropic's cloud runs that agent, which drives a local Minecraft bot over MCP. Most diamonds wins, and fewest tokens breaks ties.

The local side sits in `bot/`. Three things are kept there: the mineflayer bot that plays the game, the Minecraft server it plays on, and the relay client. The bot connects outbound to the event server and the cloud agent reaches it through that connection, so nothing on the participant's machine is exposed to the internet and no tunnels are created.

The shared side sits in `event/`, the event server. It has four components: the leaderboard, the wiki MCP, the bot relay and the admin panel. Deploying it is the facilitators' job. Participants don't run it themselves, although `setup.sh` starts a local one in solo mode.

That script, `setup.sh`, is the participant launcher. It handles dependencies, the Minecraft server, the bot and the relay, and it automatically reads the event server URL and world seed from `.env.event`.

The workshop materials are licensed under Apache 2.0. They are a workshop demo that is not maintained and does not accept contributions. Agent Battle is not an official Minecraft event, and Anthropic states that it is not affiliated with, endorsed by, or sponsored by Microsoft / Mojang.